Account binding applies to the thinking blocks of Claude Fable 5.2 and Claude Mythos 5.2: a block is usable in the account where it was produced, or in an account linked to that one, and nowhere else. When some other account replays it, the reported reason is `organization_binding_mismatch`. That report appears on the Claude API and, where these models are offered there, on Google Cloud Vertex AI.